**Which system prompt Claude Code uses by default**

*Q: Same default system prompt for every model?*

A: No, the default depends on the model. Claude Code has a full system prompt and a shorter one with abbreviated tool descriptions, selected by the `CLAUDE_CODE_SIMPLE_SYSTEM_PROMPT` environment variable. While that variable is unset, Haiku 4.5, Sonnet 5, Opus 4.7, and earlier models in those families get the full prompt, and newer models get the shorter one. A session on Opus 4.7 therefore starts with the full prompt by default, whereas a newer Opus model starts with the short version. For consistency across models, set the variable yourself: `1` selects the shorter prompt everywhere, and `0`, `false`, `no`, or `off` selects the full one.